**Briefing: Claude Team plan price changes, January 28, 2026**

**What happened.** On January 28, 2026, Anthropic announced updates to the Claude Team plan. The company lowered prices and introduced an annual discount for premium seats. Its stated aim was to make the plan more accessible for growing teams, and the changes were available on the day of the announcement.

**The new prices.** The Team plan has two kinds of seat, standard and premium, and each has two rates depending on how it is billed. As of the update, the rates were as follows:

- A standard seat cost $20 per month with the annual discount, or $25 per month when billed monthly.
- A premium seat cost $100 per month with the new annual discount, or $125 per month when billed monthly.

The annual discount therefore took $5 per month off a standard seat and $25 per month off a premium seat.

**What the plan is.** Claude Team gives teammates a shared workspace. Everyone in it can collaborate with Claude on projects, and they can access the team's internal knowledge through connectors.

**How it is managed.** Admin controls and billing are centralized on the Team plan, which Anthropic says makes it easy to manage a team. Anthropic pointed readers who wanted more information about the changes to its Help Center.